**Q: fakechat URL? And can I move it to another port?**

The server of the fakechat plugin for Claude Code prints its URL to stderr on startup:

```
fakechat: http://localhost:8787
```

Open `http://localhost:8787` in a browser and type. Your messages go to the Claude Code session, and the assistant replies in-thread.

To use a port other than 8787, set `FAKECHAT_PORT`. Since the address is printed to stderr, that is the stream to check for it. The server also won't connect unless the session was launched with the channel flag, so start Claude Code this way:

```sh
claude --channels plugin:fakechat@claude-plugins-official
```